`Activity` records, the events returned by the Compliance API's Activity Feed, have five fields that serve as join keys for a SIEM (security information and event management system):

- `actor.user_id`
- `actor.email_address`
- `actor.ip_address`
- `actor.user_agent`
- `created_at`

Joining on these fields correlates an event in a Claude organization, such as an authentication or a file upload, with entries already held in the SIEM.